**Reconnecting to a Managed Agents event stream in PHP**

A Claude Managed Agents session reports its progress as events, which the PHP SDK exposes through the beta namespace in two ways: a live stream (`streamStream()`) and a stored history (`list()`). A client that loses its connection mid-session needs both, in a particular order.

The stream comes first. It delivers only events that occur after it opens, so opening it before reading history lets it buffer whatever happens while the history is being read. The history is listed second, and each past event's ID is recorded. Only then does the client iterate the stream. An event may appear in both the history and the buffer, and the recorded IDs keep it from being handled twice.

```php
$streamingClient = new GuzzleHttp\Client(['stream' => true]);

$stream = $client->beta->sessions->events->streamStream(
    $session->id,
    requestOptions: ['transporter' => $streamingClient],
);

$seenEventIds = [];
foreach ($client->beta->sessions->events->list($session->id)->pagingEachItem() as $event) {
    $seenEventIds[$event->id] = true;
}

foreach ($stream as $event) {
    if (isset($seenEventIds[$event->id])) {
        continue;
    }
    $seenEventIds[$event->id] = true;
    echo "{$event->type}\n"; // handle the event here
    if ($event->type === 'session.status_idle' && $event->stopReason->type !== 'requires_action') {
        break;
    }
}
$stream->close();
```

The `$seenEventIds` array acts as a set keyed by event ID. A known ID triggers `continue`; an unknown ID is added and the event is processed.

An idle status alone does not end the loop. When the stop reason is `requires_action`, the session is waiting on the client, so the loop keeps streaming and each paused call gets its answer at its own event. Any other idle reason breaks the loop, and `$stream->close()` follows. The streaming Guzzle transporter is needed because PHP's default buffered PSR-18 client never returns for this open-ended stream.